**Splitting submitted diagnosis codes into covered and non-covered**

To learn which of a request's ICD-10 diagnosis codes a coverage policy covers, two set operations are enough. With `submitted_codes` holding the request's codes and `policy_covered_codes` set to `lcd_details['covered_icd10_codes']` from the retrieved policy details, the split looks like this:

```python
covered = set(submitted_codes) & set(policy_covered_codes)
non_covered = set(submitted_codes) - set(policy_covered_codes)
```

Codes on both lists land in `covered`, and codes submitted but absent from the policy land in `non_covered`. The Prior Authorization Review skill in anthropics/healthcare does this at Step 7 of its Intake & Assessment subskill, called the Code Alignment Check.